**Recipe: a Maven smoke test for a newly launched Claude model**

*Goal:* confirm from Java that you can send a message to a new model, here Claude Opus 5.6, and see its reply on the console.

*Ingredient:* the Anthropic Java SDK, declared as a Maven dependency with group `com.anthropic`, artifact `anthropic-java` and version `3.24.0`.

```xml
<dependency>
    <groupId>com.anthropic</groupId>
    <artifactId>anthropic-java</artifactId>
    <version>3.24.0</version>
</dependency>
```

*Method:*

1. Obtain a client. `AnthropicOkHttpClient.fromEnv()` resolves credentials from the environment.
2. Describe the request with `MessageCreateParams.builder()`, supplying a model, a `maxTokens` value and a user message.
3. Call `client.messages().create(params)` and keep the `Message` it returns.
4. Print the text.

```java
AnthropicClient client = AnthropicOkHttpClient.fromEnv();

MessageCreateParams params = MessageCreateParams.builder()
    .model("claude-opus-5-6")
    .maxTokens(16000L)
    .addUserMessage("What is the capital of France?")
    .build();

Message response = client.messages().create(params);

response.content().stream()
    .flatMap(block -> block.text().stream())
    .forEach(textBlock -> System.out.println(textBlock.text()));
```

*Why the model is a string:* the SDK also defines typed constants on its `Model` class, but those lag behind launches, and a brand-new model may not have one yet. The `.model(String)` overload works with every model id. Testing another model later only requires changing the text between the quotes.

*Why printing takes three lines:* the reply is delivered as content blocks, which `response.content()` exposes. The `flatMap` step maps each block through `block.text().stream()`, leaving a stream of text blocks. The string you want comes from calling `text()` once more, this time on each text block.